Three pieces of news reach Anil, who runs a landscaping firm, in the same week. An office park has a new owner, a manufacturer has won a large contract, and a hotel has posted angry reviews of its grounds crew. He wants to know how much each one matters as a sales opening.

Under the lead-finder skill in Anthropic's Small Business plugin, all three score 8 out of 10 on signal, the part of a lead's score that measures whether something is happening right now. The skill gives each trigger its own reason:

- A leadership or ownership change scores 8 because new decision-makers re-evaluate vendors.
- Funding, an acquisition or a major contract won scores 8 because money and new needs arrive at once.
- Recent poor reviews of the current provider score 8 because they show active dissatisfaction, which the scoring guide calls "usually the warmest signal available."